**Q: How do I stop a Claude Managed Agents session from running up a big bill? And if I set a limit, am I stuck with it?**

Set a budget on the session, and you can change it later. The July 2026 Claude Cookbook recipe "Budgets: cap what a session can spend" puts an enforced list-cost budget on a Claude Managed Agents session. The budget's amount is in cents, so "500" means $5. While the session runs, you can watch spend accumulate through `session.usage` events. When the cap is reached, the session pauses with `budget_reached`, which your code can catch. The cap isn't fixed at creation: `sessions.update` lets you raise it, lower it or remove it.